**Is there an "owner override" in Claude Tag read-only mode? Our CTO owns the organization and still got blocked changing a setting.**

There is no override. While read-only mode is on, claude.ai and Slack refuse a specific set of manual changes to your Claude Tag configuration, and a refused change is refused for an organization owner just as it is for everyone else. Not every manual change is blocked, though. Some remain allowed, such as changing the reply mode.

If you plan to manage the configuration programmatically, note that the Claude Tag API is in beta, uses the beta header `experimental-claude-tag-2026-10-21`, and is available only to Claude Enterprise organizations.